**Lab notes: editing the last `user` message after an unusable Claude response**

*Goal.* Record how our Claude API test agent places async tool results when a response is left out of `messages`. We drop a response when it is empty or when `max_tokens` cut it off in the middle of a tool call. The `user` message that we sent last then still ends `messages`, and new results go into it.

*Case A: the message has no block for the call.* We add the new result, whether it is running or final. Everything else in the message stays as it is. That includes a wait call's answer, which records how that wait ended.

*Case B: the message has the call's first running result (the block that first told Claude the call was running), and the job has finished.* The final result replaces the block alone and keeps the job ID. For job 12, after an empty response, the last message becomes:

```json
{
  "role": "user",
  "content": [
    {
      "type": "tool_result",
      "tool_use_id": "toolu_01",
      "content": "Job 12: 227 passed, 1 failed: test_login"
    }
  ]
}
```

*Case C: same starting block, but the job is still going and has new output.* We leave the block unchanged and don't send the output yet. The default is to keep waiting and include the output in the call's final result. When it has to reach Claude sooner, we send the request again, take Claude's response, and deliver the output as a late result after it.

*Constraint on message threads.* Cases A and B edit a message that was already sent. On a message thread, a later request can't change an earlier message, so the agent edits its own copy of the conversation and replays it in a new thread.